**No calculations in Phase 3 of earnings-preview-single**

Phase 3 of the `earnings-preview-single` skill, in the S&P Global plugin within anthropics/financial-services, is limited to collecting competitor data. Its instruction to Claude reads: "Do NOT calculate P/E or returns yet." Once the phase ends, the raw prices, earnings per share, market caps and consensus estimates are on disk. Price-to-earnings ratios and stock returns are computed later, in Phase 6 (Verification), which reads from those saved files.